**Which rules are mandatory on the Claude Code team?**

Fiona Fung, Director of Engineering for Claude Code and Claude Cowork, listed three non-negotiable core principles at Code w/ Claude SF 2026. The first was to relentlessly dogfood the product, meaning use it yourself: every team member, cross-functional partners included, uses Claude Code and also Claude Cowork. The second was to keep the team as flat as possible. The third was not to hesitate to kill processes that no longer work. On that last point, she said team members have explicit permission to question and kill old processes when something doesn't make sense anymore.